Growth, margins and market position are the factors named as drivers of a valuation premium or discount in Anthropic's workflow for industry reports. They are examined alongside current trading multiples (valuation ratios) for the sector and their historical range, multiples from recent M&A transactions, and a comparison of the sector with the broader market. Together these four items make up Valuation Context, the fourth step of the sector-overview skill in the anthropics/financial-services GitHub repository.